**Q: We moved to Claude Platform on AWS. I assumed my old curl to `api.anthropic.com` with a bearer API key is still the way to pull an environment's queue statistics. Does anything change?**

The host and the authentication both change. On Claude Platform on AWS, the beta Get Queue Statistics request goes to a regional `aws-external-anthropic` host, is signed with AWS SigV4 using your AWS credentials and session token, and carries your workspace ID in the `anthropic-workspace-id` header:

```bash
curl https://aws-external-anthropic.$AWS_REGION.api.aws/v1/environments/$ENVIRONMENT_ID/work/stats \
    -H 'anthropic-version: 2026-10-21' \
    -H 'anthropic-beta: managed-agents-2026-04-01' \
    --aws-sigv4 "aws:amz:$AWS_REGION:aws-external-anthropic" \
    --user "$AWS_ACCESS_KEY_ID:$AWS_SECRET_ACCESS_KEY" \
    -H "x-amz-security-token: $AWS_SESSION_TOKEN" \
    -H "anthropic-workspace-id: $ANTHROPIC_AWS_WORKSPACE_ID"
```

The path, `/v1/environments/$ENVIRONMENT_ID/work/stats`, and the version and beta headers match the direct Claude API call.